**Q: My app saved Claude's structured JSON as the final report, but an async lookup was still going. How do I detect that?**

With async tools on the Claude Messages API, Claude can end its turn while a call is running. Structured outputs are supported, but a JSON response isn't always the final answer. You have two ways to tell:

1. Add a field to your schema that says whether the work has finished. The name is yours to choose, so a response might look like this:

```json
{"work_finished": false, "summary": "Lookup still running"}
```

2. Check your own record of running calls before you treat the response as final.

Save the report only once one of those checks says the work is done.